**Where to find a round's results, and what the runner leaves alone**

To check how a single case scored in an eval hill-climbing round for a Claude-powered app, open `vN/results.jsonl` in that round's directory. The aggregate sits in `vN/summary.json`, and the transcript of case `<id>` on repetition `<k>` is at `vN/traces/<id>_rep<k>.json`. An eval runner for the `/claude-api hillclimb` loop produces those three outputs. One further file is derived from them by the report builder, in either its full or lite form, and needs no code in the runner: `trajectory/scores.tsv`.